**When memory responses on Amazon Bedrock include the text**

Whether a response carries the `content` of a `memory` or `memory_version` varies by operation on the beta memory endpoints that the Claude API offers on Amazon Bedrock. (A memory is a text document kept at a path in a memory store.) Listing, creating and updating fall back to the `basic` setting, under which a memory's `content` is `null`. Retrieving falls back to `full`, which includes it. The setting comes from the optional query parameter `view`, whose type is `BetaManagedAgentsMemoryView`.